**Q: My script loops until `latest_version_id == served_version_id` on a Claude Enterprise plugin, to confirm a new version went live after scanning. Sometimes it hangs forever. Why?**

The two pointers are not guaranteed to match, so that loop has no dependable exit. In the Plugins API, a waiting version is one that is stored while the version members are served stays the same, pending a content scan. While scanning is on, it is served only when its `content_scan` reads `completed` with `pass` or `warn`. It is then normally served without anyone choosing it.

A waiting version might never be served, for example when the scan fails or an upload cancels the wait. Drop the polling on the pointers and read the version's own `content_scan` to learn how its scan went.